An engineering group's IDE extension passes its own policy to Claude Code, but on company laptops that policy seems to vanish. Helen, the administrator, wants both the extension's rules and the company's rules in force.

Settings from a launching application are called parent settings, and Claude Code can ignore them by default when an admin source supplies the policy. Helen sets `parentSettingsBehavior` to `"merge"` in the highest-priority managed source:

```json
{
  "parentSettingsBehavior": "merge"
}
```

Merging can loosen policy as well as tighten it. Claude Code filters parent settings, yet some keys that pass the filter can grant access. Unless Helen also sets the `allowManaged*Only` locks, such as `allowManagedPermissionRulesOnly`, the host's permission allow rules and sandbox allowlists apply. The locks don't cover every key; `availableModels` is one that falls outside them, so she should review such keys separately.